Months ago, a retailer's legal team classified the use of AI to summarize support tickets. Now an operations lead wants AI to summarize recorded support calls, and a legal ops manager wonders whether the earlier answer carries over.

This is a near match for the use-case-triage skill in Anthropic's claude-for-legal ai-governance-legal plugin: a proposal similar to an entry in the use case registry (the practice profile's record of classified AI uses) but not identical to it. The skill tells Claude to apply that entry's classification and to flag that it did so, in these words:

"This looks like [registered use case] — I'm applying that classification, but if the scope is meaningfully different, it may need its own assessment."

The manager therefore gets the existing classification along with a warning that a meaningfully different scope may call for a separate assessment.